**A session with a memory store shows `requires_action` moments after being claimed, with no error anywhere in its events. Do I have to throw it away and start a new one?**

You can recover it. In Managed Agents (beta), a session that sits `idle` with a `requires_action` stop reason and no error event shortly after a self-hosted worker claimed it indicates a mount failure: the worker could not mount a memory store and failed the work item. The worker's log holds the failure. Fix the cause on the host first, for example an unwritable `/mnt/memory` or a leftover store directory. Then send the session a `user.interrupt` event. Its work is queued again, and the next worker that claims it retries the mount.